Working on a single Claude Code conversation from two places at once can jumble its messages. In the VS Code extension, you learn that a second Claude Code process is holding a conversation when the prompt box is replaced by the text `This session is still open somewhere else`. Make sure that process is gone first, and only then select **Open here anyway**.